Using the tool runner, a beta feature of Anthropic's SDKs that automates Claude's tool-use loop, is a two-step process. Step one is definition: each tool is written with the SDK's helper, such as the `@beta_tool` decorator in Python. Step two is handing the defined tools to the runner, which executes them when Claude calls them.

```python
from anthropic import Anthropic, beta_tool

client = Anthropic()


# Step 1: define
@beta_tool
def calculate_sum(a: int, b: int) -> str:
    """Add two numbers together.

    Args:
        a: First number
        b: Second number
    """
    return str(a + b)


# Step 2: run
runner = client.beta.messages.tool_runner(
    model="claude-opus-5-6",
    max_tokens=1024,
    tools=[calculate_sum],
    messages=[{"role": "user", "content": "What's 15 + 27?"}],
)
for message in runner:
    print(message)
```